# How to Show Phase Progress for a Managed Agents Workflow Run

In Claude Managed Agents (beta, header `managed-agents-2026-04-01`), a workflow run executes a program that the agent wrote to coordinate many agents. The program can split its work into phases, which are named stages.

**Step 1: Save the plan.** `workflow_run.created` tells you that the agent started a run. It carries `workflow_run_id`, the run's `name` and `description`, and `phases`, where each declared phase has an `id`, `name`, and `description`. Track the run as open and display its name.

**Step 2: Allow for sparse data.** `phases` is always present, but it can be empty. A `description` is null when the workflow supplies none. The names and descriptions are model-written and may echo your request, and the server sometimes assigns a run's `name`.

**Step 3: Resolve names and pair events.** Phase events carry `workflow_run_phase_id` without a name, so look the name up in the saved `phases`. An end event's `phase_started_id` is the `id` of the start event that it closes.

This Python code handles events parsed from JSON into dicts:

```python
phase_names = {}
open_phases = {}  # start event id -> label

def on_event(event):
    kind = event["type"]
    if kind == "workflow_run.created":
        for phase in event["phases"]:
            phase_names[phase["id"]] = phase["name"]
    elif kind == "workflow_run.phase_started":
        phase_id = event["workflow_run_phase_id"]
        open_phases[event["id"]] = phase_names.get(phase_id, phase_id)
    elif kind == "workflow_run.phase_ended":
        open_phases.pop(event["phase_started_id"], None)
```

**Step 4: Avoid depending on order.** Phases run one at a time, in listed order, at most once each, but the API makes no guarantee of that. The dict tolerates several open phases, and the `get` fallback covers an unlisted phase. A listed phase might also never start, even in a run that completes.